**What date format do Claude Academy enrollments use, and why is the badge date empty for some people?**

The List Academy Enrollments endpoint (`GET /v1/organizations/academy/enrollments`) returns `created_at`, `updated_at` and `badge_issued_at` as RFC 3339 timestamps, for example `2026-12-08T18:04:10Z`. `created_at` marks the member's first enrollment. `updated_at` is the latest of three moments: Claude Academy recording the enrollment, the last change to `status` or `badge_issued_at`, and the member moving the enrollment to your organization.

An empty badge date is normal. `badge_issued_at` stays null as long as the member holds no badge for that course, so handle null before parsing it.

You need Claude Enterprise and an Admin API key with `read:academy`; Claude Platform (Claude Console) organizations and those with HIPAA readiness enabled can't use the endpoint.